Getting a confirmation, a choice or a short form from the user needs no UI code or added packages when a Model Context Protocol (MCP) server sends a flat JSON schema for the host to render as a native form. There is a hazard: a client that doesn't advertise the capability makes the SDK throw. Support among hosts is new, having shipped in Claude Code v2.1.76 while Desktop remains unconfirmed. Anthropic's `build-mcp-server` skill therefore advises checking `clientCapabilities.elicitation` up front and keeping a fallback, with the canonical pattern in `references/elicitation.md`. The feature is called elicitation.